Marisol maintains a small web app for a property management firm. Tenants type questions about their building's rules, and her code attaches the same 80-page rulebook to every call it makes to Claude. She wonders whether Anthropic could hold on to the document so that her app stops shipping it over and over.

The Files API does this. It is the part of the Claude API that stores your files. Her app uploads the rulebook once and gets back a file ID, a short identifier for the stored file. Each later request sends that ID in place of the whole document. In the Anthropic Python SDK, the upload call is `client.files.upload()`.

The requests get smaller, but not cheaper: the rulebook still counts as input tokens in every request that names its file ID.